The compliance-check skill in Anthropic's Legal Productivity Plugin says to check whether any exemptions apply before fulfilling a data subject request, an individual's request about their personal data. It names five exemptions common across regulations: the establishment or defense of legal claims; legal obligations requiring retention; public interest or official authority; freedom of expression and information, which it ties to erasure requests; and archiving in the public interest or scientific/historical research.